# Worked example: changing the sentry-autofix agent

Suppose a team has sentry-autofix running. This quickstart from anthropics/claude-quickstarts uses Claude Managed Agents to turn Sentry errors into pull requests, and the team wants to revise the agent's prompt.

**Finding the right file.** The host server, roughly 600 lines of TypeScript, holds a webhook route, a `sessions.create` call per issue, a loop answering the agent's one custom tool, and a Sentry OAuth login helper. The agent's model, prompt and tools are changed elsewhere, in `agents/issue-fixer/agent.yaml`.

**Editing and applying.**

```bash
$EDITOR agents/issue-fixer/agent.yaml
./agents/setup.sh
```

The setup script uses `ant apply`, a command of the `ant` CLI, which updates what changed and writes the resource IDs to `claude-lock.json`. The app reads that file. The Sentry credential already in the vault is kept on a re-run.

**Knowing the starting point for tools.** Had the team wanted to change tools instead, it would begin from the five Sentry MCP tools on the agent's allowlist: `search_issues`, `search_events`, `find_organizations`, `get_sentry_resource` and `analyze_issue_with_seer`. That list is set separately from the OAuth scopes granted to the Sentry token.

**Sharing the result.** In the quickstart, `claude-lock.json` is ignored, since its IDs are specific to whichever organization ran the setup. The README gives different advice for a project of your own: commit the lockfile. With it committed, teammates and CI update the same resources.